**Q: When should an agent on Claude Fable 5 stop and check with me during a long job? I don't want interruptions, but I don't want surprises either.**

Three conditions justify a pause: a destructive or irreversible action, a real change in scope, or input that only you can supply. Claude Fable 5 follows a short checkpoint instruction well enough that you needn't list every scenario:

```text
Pause for the user only when the work genuinely requires them: a destructive or irreversible action, a real scope change, or input that only they can provide. If you hit one of these, ask and end the turn, rather than ending on a promise.
```

The final sentence tells Claude Fable 5 to put its question to you and end the turn there, instead of closing with a promise of work.